Work that people start in a claude.ai project after its upgrade happens in the new projects experience, not in the archived classic project. Labeling that work through the beta project tag endpoints therefore means sending the ID that the upgrade created, the upgraded project's ID. The endpoints take either ID, which makes a mix-up easy to miss: a tag applied with the old classic ID lands only on the classic project.